**Quick one: starting output limit for Claude Opus 5 at `max` effort with lots of tool calls?**

Begin with `max_tokens` at 64k and tune from there. That is a reasonable default for Claude Opus 5 at either `xhigh` or `max` effort, and the same figure applies to Claude Opus 4.8 at those two levels. A limit of that size leaves the model space to think and to act across tool calls and subagents. The relevant Messages API request fields look like this:

```json
{
  "model": "claude-opus-5",
  "max_tokens": 64000,
  "output_config": {"effort": "max"}
}
```

Treat 64k as a first guess, and move it up or down once you see what your own runs consume.